**Design note: budgeting a document-analysis agent on the Claude API**

**Token estimates.** Our current token counts were measured on Claude Sonnet 4.6, and we won't reuse them for newer candidates. The token count of a text depends on three things: the model's tokenizer, the language, and the type of content. Claude 4.7 and later models and Claude Mythos Preview (`claude-mythos-preview`) moved to a newer tokenizer, under which the same text becomes approximately 30 percent more tokens than on earlier models. For each candidate, we will count representative requests with Token counting, passing that model's ID.

**Model selection.** The baseline is Claude Opus 5.6, the recommended starting point for most workloads. After measuring it, we will test a lower effort level and the two lower-cost alternatives, Claude Sonnet 5.6 and Claude Haiku 5.5. The metric for comparison is cost per completed task.

**Capacity.** Rate limits are set by usage tier. Start has entry-level limits, Build raises them for growing applications, and Scale has the highest standard limits and is meant for production workloads. Anything past Scale goes through Anthropic's sales team.

**Prices assumed.** The budget uses listed model pricing, which is what the standard tiers pay. We assume no volume discount, since those might be available to high-volume users but are negotiated individually, and we leave out academic and research discounts, which also only might be available. If we later need enterprise arrangements such as custom rate limits, volume discounts, dedicated support or custom terms, the routes are sales@anthropic.com and the Claude Console.